# Matching a topic to a tool name in Public Holdings

Public Holdings is a connector that brings a Public investment portfolio into Claude. Its tool names in the Claude marketplace point to their subjects, so a topic can be matched to a group of tools by name. This guide covers four such groups.

**If the topic is an account, the portfolio or an order,** look at `get_accounts`, `get_portfolio` and `get_history`. For orders there are two choices, the singular `get_order` and the plural `get_orders`.

**When options are the subject,** the relevant names are `get_option_chain`, `get_option_expirations`, `get_option_greek` and `get_option_greeks`. A separate tool, `get_strategy_quote`, is named for quoting a strategy.

**For events,** five tools apply. Four of them start with `get_event_`, namely `get_event_categories`, `get_event_contract_bars`, `get_event_details` and `get_event_summary`. The fifth, `get_current_event`, puts the word "event" at the end of its name.

**Where tax lots are concerned,** Public Holdings has three tools. `get_tax_lots` has the plain name, `get_tax_lots_csv` adds a reference to CSV, and `get_tax_lots_for_symbol` adds a reference to a symbol.

| Topic | Tools |
|---|---|
| Accounts, portfolio, orders | `get_accounts`, `get_portfolio`, `get_history`, `get_order`, `get_orders` |
| Options and strategy quote | `get_option_chain`, `get_option_expirations`, `get_option_greek`, `get_option_greeks`, `get_strategy_quote` |
| Events | `get_current_event`, `get_event_categories`, `get_event_contract_bars`, `get_event_details`, `get_event_summary` |
| Tax lots | `get_tax_lots`, `get_tax_lots_csv`, `get_tax_lots_for_symbol` |